To see which agents and sessions Claude can reach with its `SendMessage` tool, Claude Code has the `/list-agents` command. The built-in tool behind that command is `ListAgents`. Cross-session messaging has to be enabled for the tool to show up, so a session without that feature enabled won't include it.